`error.details.error_code: "workflow_run_open"` comes with a 400 response in Claude Managed Agents (beta) when you try to archive a thread whose dynamic workflow run is still open. The one exception is a thread that the server has already archived. The request is unnecessary in any case, because the server archives each of a run's threads by the end of the run.